**Incident review: type checks failed after a minor upgrade of the Anthropic Python SDK**

*What happened.* A scheduled dependency update raised the minor version of the `anthropic` package in a Python project that calls the Claude API. The static type check in the build then reported errors. The test suite, which runs the code, passed without changes.

*First reading.* The engineer on call assumed that the release was faulty. Under SemVer, the semantic versioning convention, incompatible changes are expected to come with a new major number, and only the minor number had moved.

*What the policy allows.* The Anthropic Python SDK follows SemVer in general, with exceptions, so a minor release carries no promise of full backward compatibility. A minor version may include three sorts of backward-incompatible change:

1. Those that touch static types alone and do not break behavior at runtime.
2. Those made to library internals that are technically public but were not intended or documented for external use.
3. Those that the vast majority of users are not expected to notice in practice.

*Finding.* The failure matched the first sort. Static types are the annotations that a checker reads without running the program, and a minor release may alter them incompatibly as long as the change stays in the types and the running code keeps working. Passing tests alongside failing type checks is consistent with that allowance.

*Actions.* The team adjusted its own annotations and merged the update. It also added a step to its upgrade routine: when a release of the SDK produces a surprise, look at the SDK's source code, hosted on GitHub in `anthropics/anthropic-sdk-python` (https://github.com/anthropics/anthropic-sdk-python), before treating the release as defective.